Copying 200 lines of a component into a prompt so that Claude can see it is unnecessary in Claude Code. You can name the file, or an entire directory, and Claude brings it straight into context. A prompt such as the one below loads both a component and a design document:

```
the styles in @src/components/Button.tsx look off, check against @docs/design-system.md
```

The mechanism is the @-reference: type `@` and then the path.